Eight quarters of raw financial data typically yield only 4 year-over-year growth bars, because a growth figure needs both the quarter itself and the same quarter a year earlier to be present in `financials.csv`. Quarters lacking that comparison are left off entirely, labels included. The bars that remain are green when growth is positive and red when it is negative, and the legend is omitted because the coloring is self-explanatory. This describes the revenue growth bar chart in S&P Global's earnings-preview-beta report template, where the `createRevGrowthChart` helper hides the legend:

```js
plugins: { legend: { display: false } }
```